An owner reading the sample summary for Cascade Candle Co. first sees a bold line reporting USD 4,150 net for March 2024, up 34% from February. After that come revenue of USD 18,400 and the Spring Collection launch behind it, gross margin slipping from 62% to 60% because of beeswax costs, otherwise flat expenses, and a numbered watch list for April. This order, running from headline net income through revenue, margin and other expenses to the watch list, is the structure of the example profit-and-loss narrative in the month-end-prep skill of Anthropic's Small Business plugin.